**Q: Claude Academy's small business course keeps mentioning "the 4Ds." What are they?**

They are Delegation, Description, Discernment and Diligence. Together these four competencies make up the 4D Framework, which the course "AI Fluency for small businesses" presents as the foundation of AI Fluency, meaning the ability to use AI efficiently, effectively, ethically and safely. The course calls them the four competencies at the heart of effective AI collaboration. The first lesson names the framework and pairs the competencies into two loops, Delegation-Diligence and Description-Discernment. The second lesson is where you learn the 4D Framework itself.